**If my Zoom chatbot's production webhook is on HTTPS, I can skip checking signatures, can't I?**

No, you need both. The security best practices in the build-zoom-team-chat-app skill, part of the Zoom plugin in Anthropic's knowledge-work-plugins repository, list them as two separate items for Zoom Team Chat integrations. One says to always validate webhook signatures using the `x-zm-signature` header, which carries the signature on the incoming request. The other says to use HTTPS, which the skill describes as required for production webhooks. The signature rule is worded as "always", with no exception for endpoints that already use HTTPS.